A contractor adapting a commerce agent sample for a vacation-rental client wants to know which settings the travel version adjusts, so she can see what her own domain might need to set.

In Anthropic's anthropics/commerce-agents repository, the ACME Travel example keeps both agent configs in one file, `api/agent_config.py`. The shopping config, used for the traveler's storefront, makes two changes: it asks for `travel_date` on dated searches, and it sets a `domain_rules` line on naming places. The `travel_date` request matters because the storefront backend enforces that filter as availability. The merchant config, used for the supplier's portal, adds the field `nightly_rate` to two lists, `price_bearing_fields` and `listing_update_blocked_fields`. For her rental project, this file is the place to compare against, since it shows the travel-specific settings of both agents side by side.